The "well-structured prompt example" is a sample Claude Code prompt in the appendix (Chapter 08) of Anthropic's guide "Scaling agentic coding across your organization". It asks Claude Code to build a REST API for user management and opens with this command:

```
claude-code --task "Build a complete REST API for user management with authentication, validation, and comprehensive testing"
```

After the tech stack and the endpoint list, the prompt specifies the data model, security, validation, error handling, response formats, testing, additional features, project structure, deliverables, performance considerations and development standards.